A tool search tool request in the Claude API's Python SDK is a `client.messages.create` call with two kinds of entries in `tools`. The search tool entry has only `type` and `name`. Each deferred tool, one that loads only after Claude finds it, is a normal definition with `"defer_loading": True` added. This example uses `claude-opus-5-6` and the Regex variant:

```python
client = anthropic.Anthropic()

response = client.messages.create(
    model="claude-opus-5-6",
    max_tokens=2048,
    messages=[{"role": "user", "content": "What is the weather in San Francisco?"}],
    tools=[
        {"type": "tool_search_tool_regex_20251119", "name": "tool_search_tool_regex"},
        {
            "name": "get_weather",
            "description": "Get the weather at a specific location",
            "input_schema": {
                "type": "object",
                "properties": {
                    "location": {"type": "string"},
                    "unit": {"type": "string", "enum": ["celsius", "fahrenheit"]},
                },
                "required": ["location"],
            },
            "defer_loading": True,
        },
    ],
)
```